Querying the Models API, the model-metadata part of the Claude API, settles three kinds of question: the size of a given model's context window, whether a given model supports vision, thinking or effort, and which models support a given feature. It also serves a programmatic purpose. An application can call it while running and pick a Claude model by capability, rather than having the choice fixed in advance.